Upload first, ask second: that is the order for sending Claude an image by ID from the Python SDK. The upload call to the Files API takes the file name, a handle opened with `"rb"` and the media type, and returns an object whose `.id` identifies the image. The `content` list built below then goes into a user message for `client.messages.create`. Claude Models on Google Cloud (Google managed) and Amazon Bedrock are base64-only and exclude this route, whose source type is `"file"`.

```python
import anthropic

client = anthropic.Anthropic()

with open("vision-example.jpg", "rb") as f:
    file_upload = client.files.upload(file=("vision-example.jpg", f, "image/jpeg"))

content = [
    {
        "type": "image",
        "source": {"type": "file", "file_id": file_upload.id},
    },
    {"type": "text", "text": "Describe this image."},
]
```